# Code Review: `cacheScope` on an Authenticated MCP `tools/list`

The change under review adds caching hints to a Model Context Protocol (MCP) server that follows specification revision 2026-07-28. The server requires an access token and filters its tool list per user. The two pages of one `tools/list` request now carry these caching fields (other fields omitted):

```json
{ "resultType": "complete", "ttlMs": 300000, "cacheScope": "private" }
```

```json
{ "resultType": "complete", "ttlMs": 60000, "cacheScope": "public" }
```

**Comment 1 (blocking): mixed scopes.** `cacheScope` says who may reuse a cached response, and all pages of one list request MUST have the same value. The first page is `"private"`, so the second MUST be `"private"` as well. The differing `ttlMs` values (freshness periods in milliseconds) are allowed and can stay.

**Comment 2: `"public"` is wrong for this list.** The pull request argues that authentication on the endpoint keeps page two contained. It does not. A client may cache an authenticated `tools/list` result marked `"public"` and share it outside the authorization context of the original request, so callers with different access tokens can read the same cache entry. Implementors should make the scope reflect the intended visibility of the primitive, here the tools, and a list filtered per user fits `"private"`.

**Comment 3 (blocking): removed permission checks.** The diff deletes the per-tool access check on the grounds that `"private"` covers it. Servers MUST apply appropriate access controls for each primitive and MUST NOT depend on `cacheScope` alone to stop unauthorized access. Please restore the check.

Corrected second page:

```json
{ "resultType": "complete", "ttlMs": 60000, "cacheScope": "private" }
```